**Is citations an argument to `messages.create`?**

*I tried passing a citations option alongside `model` and `max_tokens` in the Python SDK. Wrong place?*

Yes. In the Claude Messages API, the switch belongs on the document content block, as a sibling of `source`, `title` and `context`. Your question travels in its own `text` block within the same user message:

```python
client = anthropic.Anthropic()

response = client.messages.create(
    model="claude-opus-5-5",
    max_tokens=1024,
    messages=[
        {
            "role": "user",
            "content": [
                {
                    "type": "document",
                    "source": {
                        "type": "text",
                        "media_type": "text/plain",
                        "data": "The grass is green. The sky is blue.",
                    },
                    "title": "My Document",
                    "context": "This is a trustworthy document.",
                    "citations": {"enabled": True},
                },
                {"type": "text", "text": "What color is the grass and sky?"},
            ],
        }
    ],
)
print(response)
```

The `title` and `context` fields are optional and are not cited from. If you add more documents, each one needs `"citations": {"enabled": True}`, since a request can't mix enabled and non-enabled documents.